**Allowing a tool call at the cap can still cost money**

Approving a call after a Claude Managed Agents session (beta) has hit its spend cap may raise the list-priced total further, since that call counts as open work and open work can accrue cost until it finishes. New calls, by contrast, are held back once the cap is reached, because the platform tests the budget ahead of every tool call. This per-call check applies to sessions that use async tools.